**Counting real value changes across a backfill**

*Experienced with SIEM pipelines, new to this feed. I'm counting how often Security posture attestations switch value, using `action == "changed"` from the Compliance API Activity Feed. Any trap?*

There is one for older data. An `org_security_control_attestation_updated` activity with `action` `changed` and a `created_at` on or before October 23, 2026 (UTC) can also record a save with the same value. You can spot it because `status` equals `previous_status`. Compare the two fields as well, as in this Python check:

```python
def is_value_change(activity: dict) -> bool:
    return (
        activity.get("action") == "changed"
        and activity.get("status") != activity.get("previous_status")
    )
```

Apart from that exception, a save with the same value is recorded as `renewed`.